Anthropic is told which quickstart the claude-quickstarts webhook-demo agent came from through one metadata value, `claude-quickstarts/self-hosted-sandboxes`. Another value, `self-hosted-sandboxes/webhook-demo`, identifies the particular example inside that quickstart. A reader can safely delete either line from `agents/webhook-demo.md`. The origin value is stored under the key `anthropic_cookbook`, and the example's name is stored under `anthropic_quickstart`:

```yaml
metadata:
  # Names the example within the quickstart. Safe to remove.
  anthropic_quickstart: self-hosted-sandboxes/webhook-demo
  # Tells Anthropic which quickstart this agent came from. Safe to remove.
  anthropic_cookbook: claude-quickstarts/self-hosted-sandboxes
```